A refused upload is still possible while Claude Enterprise Inference hooks are set not to act on denials. If **Check files** (beta) is on, a few files get turned away anyway, one example being when Anthropic is unable to read the organization's settings. Tool calls have no such exception: with **Validate tool calls** enabled, their frames go to the AI security server for a verdict and none is stopped. Both behaviors describe shadow mode, which gathers verdicts on live traffic.